To let people launch an MCP App directly, with no prompt to Claude, a developer uses entry points. With this capability, the interactive UI from the developer's MCP server can be opened from Claude's **Artifacts** page and pinned to the sidebar. A local server won't do, since the connector must be backed by a remote one. A directory connector additionally needs a Verified listing, and the developer should confirm the organization's access first, because some organizations don't have entry points.